Workers are the programs in self-hosted Claude Managed Agents that take work from the server and run an agent's shell and file tools in sandboxes. A worker opens the connection to the server, just as your applications do. The reverse direction doesn't occur: the server never connects to a worker. Anthropic, for its part, has no remote access either to the server or to the server's log.